**Q: I saw `panic(err)` under `examples/` in the Anthropic SDK for Go. I take it reviewers let that pass on purpose?**

They do. The repository's own rules in the anthropic-sdk-go `REVIEW.md` say not to report `panic(err)` on a failed call in `examples/`. Four other things are on that list. An exported `Reset…ForTest` hook is exempt, since its name says it is for tests. So is platform translation or request signing middleware that reads every request. Unknown keys dropped by a caller's own `json.Unmarshal` into a param type aren't reported either. Last is a `context.Context` field on a type whose `Next` takes no context, such as `WorkPoller`.